Customers of a 3D-printing service upload a part, an MCP (Model Context Protocol) tool renders a preview picture, and Claude is supposed to point out thin walls. The developer has wrapped every call in error handling and assumes that a lost picture would trigger it.

It would not. On a Claude deployment hosted on Azure in Microsoft Foundry, an image returned by an MCP tool is swapped for text, and the request completes with no error. That differs from features such as code execution or the Files API, which Azure-hosted deployments refuse with `400 Bad Request`.

So a successful response does not prove that the preview reached Claude. The swap belongs to Azure hosting. To move off it, create a new deployment of the model's Hosted on Anthropic version, send that deployment's name as `model`, and delete the old deployment once traffic has moved.